**Troubleshooting: Claude API requests that used to work now return an error**

*Symptom 1: every call to `claude-3-haiku-20240307` fails.*
Claude Haiku 3 was retired on April 20, 2026. From that date, all requests to the model return an error, so changing the prompt or retrying does not help. The recommended upgrade is Claude Haiku 4.5.

*Symptom 2: long prompts to Claude Sonnet 4.5 or Claude Sonnet 4 fail, even though the request carries `context-1m-2025-08-07`.*
That value is the beta header for the 1M token context window, and the beta ended for these two models on April 30, 2026. The header no longer does anything on them. They fall under the standard context window of 200k tokens, and a request that exceeds it returns an error. This explains why only your largest requests break. To keep working with 1M tokens of context, switch to Claude Sonnet 4.6 or Claude Opus 4.6. Both include the 1M window at standard pricing, and neither needs a beta header for it.

*Symptom 3: code written for Claude Opus 4.6 breaks after a switch to `claude-opus-4-7`.*
Claude Opus 4.7 launched on April 16, 2026 for complex reasoning and agentic coding. It costs the same as Claude Opus 4.6, $5 / $25 USD per MTok (million tokens), which can make it look like a simple swap. It has an updated tokenizer, however, and includes API breaking changes relative to Opus 4.6. Work through Anthropic's migration guides and adjust the request before you upgrade production traffic.